**Briefing for team leads: bringing your brand and code into Claude Design**

*Based on an article of July 24, 2026 by Nate Parrott, a product designer at Anthropic.*

**Availability.** At the time of the article, Claude Design, Anthropic's tool for creating visual work with Claude, was in beta on the paid Claude Pro, Max, Ultra, Team, and Enterprise plans. It works inside any conversation with Claude, including Claude Code and the Artifacts tab. People already working at claude.ai/design see no change.

**Design systems.** A design system here is a set of components that Claude generates from your brand material and then builds with. You supply logos, slide decks, screenshots, typography specs or anything else you reuse, as raw uploads, design files, or a GitHub repo, and Claude analyzes them. After that, it checks its own output against the system and corrects it before you see the result. More than one system can be kept.

**Control.** Larger teams can standardize: an admin is able to approve a single standard design system and lock down edits to it.

**Existing products.** For a feature that belongs to an app or website you already run, there are two ways to give Claude the real thing. You can connect GitHub, or you can work from your local codebase in Claude Code. Claude fetches your components and existing screens and starts from them. Parrott reports that it can recreate existing designs with "pretty high fidelity", and he qualifies this as taking a few tries.